OpenTelemetry is supported in Claude for Microsoft 365 as a monitoring option for Enterprise admins. They can configure it to stream three kinds of data to their own collector: prompts, tool calls and document references. According to Anthropic, this lets security teams see exactly what Claude does across every app. Claude for Microsoft 365 consists of add-ins for Excel, PowerPoint, Word and Outlook.